**Porting a toolset's settings from Python to TypeScript**

Moving a Claude browser or desktop agent between the two SDKs changes some spellings but no meanings. To switch member tools on or off, both languages use `configs`. To approve or refuse every call with your own callable, both use `confirm`. To add a field such as `cache_control` to the toolset's entry in `tools`, Python uses `tool_configs` and TypeScript uses `toolConfigs`. Choose the values before constructing the instance, because these beta browser and computer toolset classes don't allow an option to change afterward.